**Cheaper processing for Claude work nobody is waiting on**

Jobs with no person waiting for the answer can be run at lower cost through the Batch API. If the job normally involves several rounds of tool calls, fetching those inputs in advance collapses it into a single request. Two conditions rule this approach out: a user expecting a reply, and a collapsed request that alters the model's reasoning.